Designing a database table for his company's Workspaces, Daniel is guessing at column names. The example response of the Claude API's List Workspaces endpoint (`GET /v1/organizations/workspaces`) shows what one Workspace object in `data` looks like:

```json
{
  "id": "wrkspc_01AbCdEfGhJkLmNpQrStUvWx",
  "archived_at": "2024-11-01T23:59:27.427722Z",
  "compartment_id": "f8a7b6c5-4d3e-4f1a-8b9c-0d1e2f3a4b5c",
  "created_at": "2024-10-30T23:58:27.427722Z",
  "data_residency": {
    "allowed_inference_geos": "unrestricted",
    "default_inference_geo": "global",
    "workspace_geo": "us"
  },
  "display_color": "#6C5BB9",
  "external_key_id": "ekey_01SDCCSbTxrXDpWc1phhtcfK",
  "name": "Workspace Name",
  "tags": {
    "env": "prod",
    "team": "platform"
  },
  "type": "workspace",
  "user_profile_id": "uprof_01SDCCSbTxrXDpWc1phhtcfK"
}
```

Three values carry recognizable prefixes: `id` starts with `wrkspc_`, `external_key_id` with `ekey_`, and `user_profile_id` with `uprof_`. The `type` field reads `"workspace"`. Two fields are nested objects rather than flat values. `data_residency` holds `allowed_inference_geos`, `default_inference_geo` and `workspace_geo`, and `tags` holds key-value pairs, so Daniel needs to flatten them or store them as JSON. The remaining fields are `archived_at`, `compartment_id`, `created_at`, `display_color` and `name`.